**Q: I think the writing-rules skill for Claude Code ships in the feature-dev plugin. Have I got that right?**

No, those are two separate official plugins, and the claude-automation-recommender skills reference lists one skill under each.

The **writing-rules** skill comes from the hookify plugin, which the reference files under automation rules. It is best for creating hookify rules for automation.

What the feature-dev plugin provides is a skill with its own name, **feature-dev**, which is an end-to-end feature development workflow. If automation rules are your goal, hookify is the plugin to install with `/plugin install`, and if you want a workflow for developing a feature from start to finish, install feature-dev.